**Q: New to evals here. I wrote a rubric for grading my Claude app's outputs and it reads really well to me. Can I go ahead and run the whole test set?**

Pilot it first. Run the grader, the check or judge model that scores each output, on a handful of cases, such as five, and look at the grades side by side with the outputs they were given for. A rubric that looks sensible in the abstract can turn out to reward the wrong thing. Rereading its wording won't reveal that; the only way to catch it is to look at what the grader actually does with real outputs from your app.